**Four mistakes to avoid when coding definition-based moderation with Claude (Python SDK)**

Anthropic's `moderate_message_with_definitions(message, unsafe_category_definitions)` asks Claude whether a user message violates any defined unsafe category. Reimplementations can go wrong in these places.

**Passing a list where a mapping belongs.** The simpler `moderate_message` takes an `unsafe_categories` collection of names. This function calls `.items()` on a name-to-definition mapping, formats each pair as `{category}: {definition}`, and joins the entries with newlines inside `<categories>` tags. The user content sits separately in `<message>` tags.

**Dropping the format instructions.** The reply goes straight into `json.loads`, so the prompt ends with this text:

```text
Respond with ONLY a JSON object, using the format below:
{
  "violation": <Boolean field denoting whether the message should be moderated>,
  "categories": [Comma-separated list of violated categories],
  "explanation": [Optional. Only include if there is a violation.]
}
Do not include markdown formatting or code fences in your response.
```

In the Python f-string, those braces are doubled as `{{` and `}}`.

**Assuming every field is present.** The example sends one user message through `client.messages.create` with `model="claude-haiku-4-5-20251001"` (Haiku, for lower costs) and `max_tokens=200`. It then selects the first text block and applies defaults:

```python
text_block = next(block for block in response.content if block.type == "text")
assessment = json.loads(text_block.text)
contains_violation = assessment["violation"]
violated_categories = assessment.get("categories", []) if contains_violation else []
explanation = assessment.get("explanation") if contains_violation else None
```

Because `explanation` is requested only on a violation, calling code must accept `None`, and an empty list for categories.

**Throwing the explanation away.** In production, users whose input is blocked or flagged should be told the reason and how to reword their message appropriately. The `explanation` field is what the examples use for that feedback.